**Q: For requests in a Message Batch, do I have to pick a thinking budget myself, or can Claude work that out?**

Either is possible, depending on the model. In the Claude API's Message Batches API (`POST /v1/messages/batches`), each request's `params` object accepts an optional `thinking` parameter. With `{"type": "adaptive"}`, Claude decides when to think and how much. With `{"type": "enabled"}`, called manual extended thinking, you set `budget_tokens` yourself, and the value must be at least 1,024.

```json
"thinking": {"type": "adaptive"}
```

```json
"thinking": {"type": "enabled", "budget_tokens": 1024}
```

Check your model before choosing. The accepted `type` values differ by model, and so does the behavior when you leave `thinking` out entirely.